Two teams at a ceramics retailer are connecting Claude to internal tools from networks that send outbound traffic through a company proxy. One team also limits where its pods may connect, and the other doesn't. They ask whether they need the same settings.

They differ in one block of the Claude Enterprise MCP tunnel's Helm `values.yaml`. A forward proxy alone doesn't call for `networkPolicy`, so the second team leaves that key out. The first team uses the chart's egress policy, its restriction on outbound connections, and gives the `anthropic` key the forward proxy's port and IP ranges:

```yaml
networkPolicy:
  egress:
    enabled: true
    anthropic: {port: 3128, cidrs: [10.20.0.15/32]}
```

That team also lists its own MCP servers under `mcpServers`, including any in the release's namespace, because the first entry ends the default rule that allows pods there.